Someone who objects to content connected with Claude should first work out which role they are in. If they run a website and want a say over whether its material surfaces when Claude searches the web, they need the controls Anthropic gives to site owners. If they instead saw something problematic that another user shared publicly, or got a problematic answer from Claude themselves, they need content reporting, which is open to users and to members of the public alike.